The hold in Anthropic's example Python async tool loop for the Claude Messages API is a delay in answering Claude's call to `wait`, the tool Claude uses when it's idle until a slow result arrives. Two conditions must both be true: `wait` is the only call in the response, and some call is running. The hold lasts until a running call finishes or the time limit passes, and then one message carries the wait answer with the late results. With nothing running, the loop answers at once. It does the same when `wait` accompanies another tool, whose first result a hold would delay.